**Can the API retry a blocked Fable 5 request for me?**

*I'd rather not write retry code. Is there a switch for this?*

Yes, the Messages API offers server-side fallback, available on the Claude API and Claude Platform on AWS. Pass a `fallbacks` list and the beta header `server-side-fallback-2026-06-01`:

```bash
curl https://api.anthropic.com/v1/messages \
  -H "x-api-key: $ANTHROPIC_API_KEY" \
  -H "anthropic-version: 2023-06-01" \
  -H "anthropic-beta: server-side-fallback-2026-06-01" \
  -H "content-type: application/json" \
  -d '{
    "model": "claude-fable-5",
    "max_tokens": 1024,
    "fallbacks": [
      { "model": "claude-opus-4-8" }
    ],
    "messages": [
      { "role": "user", "content": "Hello, world" }
    ]
  }'
```

If Claude Fable 5's safety classifiers block the turn, the API automatically retries it with Opus 4.8. The response is annotated so you can tell that the switch happened. Should Opus 4.8 be rate limited or overloaded, the turn still returns as a refusal.